Hannah leads a team of twelve engineers. She keeps posting the same reminder: please run a bug check before asking for approval. Some people remember and some don't, and she would like every pull request on GitHub checked without relying on anyone's memory.

The local `/code-review` command in Claude Code still depends on memory, because a developer has to type it in their own session. It suits an engineer who wants to find correctness bugs in a branch, a pull request or a path at a moment they choose.

For automatic coverage, the fit is Code Review, a managed service that reviews every pull request in a repository on GitHub. An Owner or a Claude Ship admin turns it on, so Hannah needs to hold one of those roles or ask the person who does.